Spoken conversations with Claude (voice mode) and Claude's ability to run code and create files (code execution) each have an organization setting whose changes the Claude Compliance API records. Calling `GET /v1/compliance/activities` surfaces them in `ClaudeOrganizationSettingsUpdated` activities, where an entry in `updates` holds the prior state in `previous_value` and the resulting state in `current_value`, both optional boolean-or-null fields. For voice mode the entry's `type` is `voice_mode_enabled`, and for running code and creating files it is `code_execution_enabled`.